**Q: Quick check on the Claude for Manufacturing morning report: the headline scrap number is an estimate at standard cost, and OEE is broken into its parts?**

Yes on both. The headline figures in the `daily-production-report` page are good output against plan, total output beside good output when the two differ, OEE (overall equipment effectiveness) with its three components of availability, performance and quality, downtime minutes, and scrap at standard cost, which is an estimate. Each caveat sits on the figure it qualifies. These figures come third on the page, below the safety blocks and the freshness banner and above the list of today's actions.